An engineer on a logistics planning service written in Go is adding a badge to each customer's settings page. The badge should say whether that shipping company's application for enterprise safeguards has gone through, and she needs to know where the answer lives.

For a platform offering Enterprise Frontier Safeguards (EFS), Claude Platform keeps the customer's status on the customer's user profile. She retrieves the profile by ID:

```
GET /v1/user_profiles/uprof_011CZkZCu8hGbp5mYRQgUmz9
```

The status is in the `programs.efs` field of the response. In Go and C# that field is spelled `Programs.Efs`, so her code reads `Programs.Efs.Status` for the overall value, which is `pending`, `active`, or `rejected`. When she wants the full definition of the object, the Claude API reference describes it as `user_profile_efs_program` on `user_profiles`.